**The Capabilities page and Managed Agents sessions**

The **Capabilities** page of the Claude Console lets an administrator turn off web search or web fetch, or restrict their domains. These settings also apply in Claude Managed Agents (beta) sessions. With a tool turned off, its calls return an error result to the agent, and the session continues. With domain restrictions set, a search result or a fetched URL must pass both the organization's restrictions and the tool's own domain lists.